A data scientist lets an agent run third-party analysis tools and fears one could misbehave, reach across the network or run up a large bill. He assumes a cap on requests will keep attackers out.

For containment, Anthropic's Zero Trust for AI Agents guide recommends sandboxed execution: container sandboxes and/or microVMs with restricted network access, limited file system mounts and syscall filtering. Against resource exhaustion it adds rate limiting and spending controls. Where possible, circuit breakers should halt tool execution when usage exceeds defined thresholds or, where Attribute-based Access Control (ABAC) is in place, when usage deviates from approved baselines. His assumption about caps needs correcting, though. The guide warns that "rate limits are friction, not barriers: they buy time but do not stop a determined agentic attacker."